**From mock tools to a real agent**

Replacing mock tool implementations with real API calls is enough to turn a workshop exercise into a real agent built on the Python Claude Agent SDK. Only the implementation behind each tool is swapped. The agent code stays as written, since tools defined with the `@tool` decorator follow one contract whether their data is mock or real. The exercise suited to this upgrade is the breakout that a participant worked on in Anthropic's Agent SDK workshop, one of three starting points the workshop recommends for real projects.